**Citations on for some requests, off for others. What does that cost me in Claude API prompt caching?**

Each switch invalidates two caches: system and messages. Enabling or disabling web search between requests has the same result.

The prompt cache is organized as a prefix hierarchy that runs `tools`, then `system`, then `messages`, and a change invalidates its own level plus every later one. The system and messages caches are the two levels that come after `tools`. If your app alternates citations or web search from one request to the next, expect both the cached system prompt and the cached conversation to be invalidated at each change.